**`/tmp/cred.json` in the Claude Code Agent Platform job for GitLab**

`/tmp/cred.json` is the Workload Identity Federation credential configuration written by the example GitLab CI/CD job (beta integration) that runs Claude Code on Google Cloud's Agent Platform. The job first saves GitLab's OIDC token to `/tmp/oidc_token`, then creates the configuration. Its `credential_source` entry directs Google's auth libraries to read the token from that file.

```yaml
- printf "%s" "$GITLAB_OIDC_TOKEN" > /tmp/oidc_token
- |
  cat > /tmp/cred.json <<EOF
  {
    "type": "external_account",
    "audience": "//iam.googleapis.com/${GCP_WORKLOAD_IDENTITY_PROVIDER}",
    "subject_token_type": "urn:ietf:params:oauth:token-type:jwt",
    "token_url": "https://sts.googleapis.com/v1/token",
    "credential_source": {
      "file": "/tmp/oidc_token"
    },
    "service_account_impersonation_url": "https://iamcredentials.googleapis.com/v1/projects/-/serviceAccounts/${GCP_SERVICE_ACCOUNT}:generateAccessToken"
  }
  EOF
```